**First time using binder-gauntlet on a fresh machine here. How do I know its sequence script works, and do I only run it once on my final designs?**

On first use in a new environment, the skill tells Claude to run the script's self-test:

```bash
python3 "${CLAUDE_SKILL_DIR}/scripts/sequence_profile.py" --self-test
```

The output should end with "self-test passed". As for timing, a single run at the end is not what the skill intends. Binder-gauntlet, part of Anthropic's anthropics/life-sciences repository, tells Claude to run `sequence_profile.py` on the shortlist every round, so that the liability motif rules come from the script instead of being re-derived each time.